**Q: So each claude-code-playground entry's README has to follow a set template?**

A: Correct. The pre-flight checklist in the pull request template of anthropics/claude-code-playground, a GitHub repository maintained by the Anthropic DevRel team, says that the entry's README must follow `_template/README.md`. The same checkbox adds a second requirement, which is that the pre-flight scan passes:

```
- [ ] Entry README follows `_template/README.md` and the pre-flight scan passes
```

Both parts have to hold for that item to be satisfied. Note that `_template/README.md` is a different file from `_template/PREFLIGHT.md`: the first is the model for an entry's README, while the second holds the full pre-flight checklist that the pull request template refers to.